**Q: Writing our on-call runbook. Can I put "99.9% uptime, all traffic" next to our Claude API Priority Tier commitment?**

Both halves need fixing. The figure is 99.5 percent, and it's a target: Priority Tier aims for 99.5 percent uptime using prioritized computational resources. It also doesn't cover all traffic. Requests beyond your committed capacity, which is a set number of input tokens and output tokens per minute, are served at standard tier, the default tier with best-effort availability.

A more accurate runbook line is "Priority Tier: 99.5 percent uptime target within committed capacity; overflow runs at standard tier." The `usage.service_tier` field in a Messages API response shows which tier handled a request. Note the contract end date as well, since service tiers are legacy and Anthropic no longer sells Priority Tier commitments.